Collection URLs in Claude Managed Agents (beta) return lists when called with a plain `GET`. `https://api.anthropic.com/v1/sessions` lists sessions, and `https://api.anthropic.com/v1/agents` lists agents. The two requests share four headers:

```bash
HEADERS=(
  -H "Content-Type: application/json"
  -H "x-api-key: $ANTHROPIC_API_KEY"
  -H "anthropic-version: 2026-10-21"
  -H "anthropic-beta: managed-agents-2026-04-01"
)

curl https://api.anthropic.com/v1/sessions "${HEADERS[@]}"
curl https://api.anthropic.com/v1/agents "${HEADERS[@]}"
```

No ID appears in either path, and neither command sends a body.